# Runbook: replacing a GitHub token on a live Claude Managed Agents session

**Use this when** a session has a `github_repository` resource (a repository cloned into its container) and the GitHub Personal Access Token behind it has to change while work continues.

**1. Confirm that rotation is the right operation.** The `authorization_token` can be replaced on a running session. The set of mounted repositories cannot: repositories are attached for the session's lifetime, and adding, removing or swapping one calls for a new session.

**2. Issue the new token with the right permission.** For fine-grained tokens, `Contents: Read` permits cloning only. An agent that pushes changes or creates pull requests needs `Contents: Read and write`.

**3. Find the resource ID.** The `id` of the resource comes back when the session is created, and `resources.list()` returns it too. Do not expect to see the old token there. `authorization_token` is one of the resource's three required fields, along with `type` and `url`, but API responses never echo it.

**4. Send the update** with the TypeScript SDK's beta namespace:

```ts
await client.beta.sessions.resources.update(resourceId, {
  session_id: session.id,
  authorization_token: newToken,
});
```

The resource ID is the first argument, and the session ID travels in the object beside the token.

**5. Leave the container alone.** There is no copy of the token in it to replace, because the token is never placed there. `git pull`, `git push` and GitHub REST calls against the attached repository pass through an Anthropic-side git proxy, which injects the token once the request has left the sandbox. That arrangement also keeps the token out of reach of any code running in the container, agent-written code included.